**`reserialized`: where to look in the code**

`reserialized` (kind `blocks_modified`) is the Claude API's preserved thinking pattern for a lossy round trip through an application's own message model. Typical damage includes altered interior whitespace, changed number formatting, coerced keys and trimmed text. Search the code for `from_dict`/`to_dict`, JSON re-encoding of history, and `.strip()` applied to content. The `prefix_diff.py` comparison script shows many `changed at char N` lines spread across messages. Persisting the wire JSON and replaying it, with no rebuilding of messages from domain objects, removes the cause.